A family-run machine shop has not connected its ERP to Claude, and Devin, the owner's nephew, needs a price for a batch of aluminum housings by Friday. He knows what the shop pays for bar stock, but nothing links Claude to those records.

Here the quote-build skill from the Claude for Manufacturing plugin has no ERP to read. It normally reads NetSuite or Infor M3, and without one it has no standard cost, no actual cost and no purchase-price history. The skill tells Claude to ask Devin directly for material prices and rates. It then tells Claude to label the whole cost buildup as supplied rather than sourced, so anyone reviewing the internal sheet can see that the figures came from Devin and were not traced to system records.